**Worked example: reading the Fakechat listing phrase by phrase**

A developer browsing the Claude plugin marketplace on claude.com comes across a plugin named Fakechat. Its summary opens with this sentence:

"Localhost iMessage-style web chat for Claude Code — test surface with file upload and edits."

Each phrase answers a separate question about the plugin.

*Where does it run?* "Localhost" is the networking term for the machine that one is already using. The Fakechat chat is hosted there.

*What does it look like?* The phrase "iMessage-style web chat" describes the form. Fakechat is a chat delivered as a web interface and modeled on the style of iMessage.

*Which product is it for?* The plugin provides this chat for Claude Code.

*Why would someone use it?* A "test surface" is somewhere to try a feature out. The longer description on the same page names the target: Fakechat is for "testing the channel notification flow."

*What can be done in the chat?* Two capabilities are named. A person can upload files, and edits are supported too.

Putting the answers together, the developer can restate the entry in one sentence. Fakechat is a marketplace plugin that adds a locally hosted, iMessage-like web chat to Claude Code, handles file uploads and edits, and exists so that the channel notification flow can be tested.